A property listings company runs an interactive agent that generates virtual tours, which take minutes each. For an overnight backlog, the developer copied the agent's request bodies into a batch, and every entry came back `errored`.

Those bodies used async tools, the Claude Messages API feature in which an app answers a slow call with a `tool_result` whose `status` is `"running"` and declares a wait tool that Claude calls until a result arrives. Batch processing doesn't offer this feature. Within a batch, a request ends with an `errored` result if it includes the wait tool or the `status` field, and either one is enough.

For the backlog, build batch requests that have no wait tool in `tools` and no `status` on any `tool_result`. Conversations that need running results and later outcomes should go through regular Messages requests outside a batch.